Prune and cascading delete are two Argo CD operations that could remove your CA's Secret from a Claude Enterprise MCP tunnel stack deployment. The exposure exists when you use your own certificate authority (CA) and its Secret is included in the manifests of the tunnel stack's Application. Keep the Secret out of those manifests so that it isn't among the objects that either operation could remove.